**Our config sets thinking off for every model. Will that carry over when we adopt Claude Opus 5.5 or Opus 5.6?**

It won't. On the Claude API, Claude Opus 5.6 (`claude-opus-5-6`) and Claude Opus 5.5 (`claude-opus-5-5`) always use adaptive thinking and have no off setting. Claude Sonnet 5.6 (`claude-sonnet-5-6`) is in the same group.

Adaptive thinking means that Claude determines when and how much to think, so on these models it can still skip thinking for a request that doesn't need it. The control you keep is depth: `output_config: {"effort": "low"}` selects the level with the least thinking. Replace the off switch in your config with an effort setting for these three models.